A freelance bookkeeper keeps her clients' books in QuickBooks and Xero. After installing Anthropic's finance plugin, she looks for a ready-made connection to her accounting software and can't find one. She suspects the installation went wrong.

The absence is expected. The finance plugin in the `anthropics/knowledge-work-plugins` GitHub repository has a category for this kind of system, ERP / Accounting, and plugin files refer to it with the placeholder `~~erp`. No server is included for it, though. The plugin's connector table gives the reason as "no supported MCP servers yet," MCP servers being what connects the plugin to outside tools. The table lists NetSuite, SAP, QuickBooks and Xero as other options for the category. Both of the bookkeeper's products are named there, but neither comes as an included server.